While writing allocation rules for a mining company's cost ledger, a developer needs to explain where a geologist's Claude spending will land. The geologist drafts survey summaries inside a claude.ai project tagged with the exploration team's code, then runs a Claude Code session outside any project that she tags with the processing plant's code.

A Usage and Cost Analytics API report with chat and session tags settles this by where the usage happens. Usage inside a project counts toward the project's tag value. Usage outside a project counts toward the value on its chat or session, which may be a Claude Code or Cowork session. The survey summaries therefore go to exploration, and the standalone session goes to the plant.

The developer gets this report by grouping by `tags.claude_apps[cost_code]`, with the company's own tag key in the brackets. It is in beta for eligible Claude Enterprise organizations.